# Questions about plugins, hooks and MCP servers in Claude Desktop v19.56994.1

All answers describe Claude Desktop v19.56994.1, dated 2026-12-22. "3P" marks changes for third-party deployments.

**Why did a plugin's hook stop in local Code sessions? (3P)**
Look for `allowManagedHooksOnly` in the Admin Console's Claude Code settings. The release made local Code sessions apply the hooks and restrictions saved there, except where a computer's own Claude Code managed settings keep them out. With `allowManagedHooksOnly` set in the console, hooks of plugins from Claude Desktop stop. The fix is to add those hooks to the console.

**Why did a hook run when nobody sent a message? (3P)**
Tasks were changed so that Claude Code can start while a person is still typing, as in the Code tab. Besides plugin hooks, an AWS profile's `credential_process` and the `otlpHeadersHelper` script can run even if nothing is sent.

**Why is a skill missing on an SSH host?**
SSH sessions started loading the same plugin skills as local sessions. A marketplace entry may list only part of the skills in its plugin's repository, and the rest may no longer load over SSH. Install a plugin that lists the skill to get it back.

**How does an admin keep out MCP servers that users or repositories define? (3P)**
The release added `strictPluginOnlyCustomization`, and the value `["mcp"]` keeps out MCP servers from users' and repositories' Claude Code files. Having a server in `managedMcpServers` does the same, but only until January 6, 2027, at the earliest. To keep them out after that, update all devices to 19.56994.1 and then set the key.